**Q: I'd like Python variables to survive between requests when I use Claude's code execution tool. Which version does that?**

Version `code_execution_20260120`, represented in the Claude Messages API by the `CodeExecutionTool20260120` object, adds REPL state persistence to version `code_execution_20250825`. REPL state here means the Python interpreter's state, such as variable bindings. Two conditions matter. Persistence applies with programmatic tool calling, and the state carries across requests that reuse the container, so a variable bound in one such request is still bound in a later one on that container. The later `CodeExecutionTool20260521` is also described in Anthropic's reference as a code execution tool with REPL state persistence. Anthropic's code execution tool guide covers what each tool version adds.